**Migration note: changing the grader of a Claude API eval**

Suppose a team rewrites the grader, the function that scores outputs, for its Claude API eval. Last month's prompt scored 71% under the old grader. This week's prompt scores 76% under the new one. These figures are illustrative, and the five-point gap between them says nothing about the prompts, because scores from before and after a grader change are not comparable.

**Version the pair.** Treat the case set and the grader as one versioned unit, so that every score can be tied to the combination that produced it. Reproducibility over time has two further conditions: dependencies are pinned and the environment is specified.

**Compare under one grader, with reps.** To rank the two prompts, score both with the same grader version. A rep is one repeated trial of a case, and the runner must be able to perform several. With only one, each score is a point estimate lacking an error bar. Report intervals with the numbers, and disregard any gap smaller than the run-to-run spread, since it is not meaningful.

**Keep the grader's side of the record.** Trajectories saved for each (case, rep) should be complete:

- every message,
- every tool call and its result,
- every error,
- the grader's own inputs and outputs.

The last item matters most during a grader migration, because it shows what the grader saw and what it decided for a given case. In the eval report's full viewer, the Transcripts tab renders these trajectories. In the lite report, each per-case row links to them.